**Q: A colleague mentioned an Anthropic piece about three patterns for agent harnesses. Was that Lance Martin's, and where does it send people who want to apply the ideas?**

Yes. "Agent Harness Design: 3 Patterns for Harnessing Claude's Intelligence" was published on April 2, 2026 and written by Lance Martin, credited as a member of technical staff on the Claude Platform team. Its three patterns are to use what Claude already knows, to ask what you can stop doing, and to set boundaries carefully with the agent harness. For using all the tools and patterns that it discusses, the article points readers to Anthropic's claude-api skill.